Inference hooks need nothing installed or deployed on user devices, because the hook is executed by Anthropic's servers. It sits after the point where a request leaves the client and before the point where the model runs, and there it asks a Claude Enterprise organization's AI security server (an HTTPS service that returns allow or deny) for a verdict. Every governed request gets the same treatment, in all of the organization's Claude products. File checks, in beta, also run on Anthropic's servers, but their reach is limited to some uploads on claude.ai.